**Does an empty target list mean a Bundle is unused?**

*Question from an administrator:* I listed the targets of a Claude Tag Bundle with the Python SDK and got nothing back. Can I mark the Bundle as attached nowhere?

```python
import anthropic

client = anthropic.Anthropic()

targets = list(
    client.beta.organization.claude_tag.bundles.targets.list(
        "capp_011CZkZjLP1cWxj5EtMmdgbq"
    )
)
print(len(targets))
```

*Answer:* No. A Bundle is a named set of access, such as connectors and repositories, and in the Claude Tag API (beta, Claude Enterprise organizations only) its targets describe just two kinds of attachment: to a Slack channel and to a Slack workspace. A count of zero proves only that neither kind exists. At least two other attachments would leave the count at zero:

- **Your Slack defaults.** These are the organization-wide values set in claude.ai. A Bundle attached there produces no target.
- **A rule that covers many channels.** Attaching a Bundle to channels by name works through such a rule, and the rule isn't reported as a target either.

Open claude.ai and look for attachments to anything other than a channel or workspace before drawing a conclusion. Until then, an accurate label is "no channel or workspace targets". If the organization uses a Slack Enterprise Grid, use the same visit to check for Grid workspaces that aren't set up, which the API doesn't list.

The reverse inference also fails. Looping over every Bundle that List Bundles returns doesn't account for every Bundle in play, because the API omits the ones Claude Tag manages itself. A Bundle that Claude Tag creates for a channel is one example, and a script that starts from the list never meets it.

The call needs an Enterprise Admin API key in `ANTHROPIC_API_KEY`, and the `read:claude_tag` scope is enough.